Tomasz runs the IT help desk at a publishing house. Editors sometimes ask whether their new phone or laptop was actually registered to vouch for their identity in Claude, and he has been settling it by asking for screenshots.

He can read the answer from Anthropic's Compliance API instead. A trusted device is a device that can be used to confirm a user's identity for sensitive actions. When one is enrolled for a user's account, the activity feed records a `trusted_device_enrolled` activity.

```
GET /v1/compliance/activities?activity_types[]=trusted_device_enrolled
```

Each such activity includes `trusted_device_id`, the identifier of the enrolled device (for example "tdev_..."). It also includes `enrollment_method`, which says how the user confirmed their identity during enrollment, and `platform`, the kind of client that sent the enrollment request.